**Q: `Glob(path)` permission rule in Claude Code throws a warning. What replaces it?**

Use `Read(path)`. Claude Code checks file permissions against `Edit` and `Read` rules only, so it doesn't consult a `Glob` rule that has a path, and it warns that the rule "is not matched by file permission checks". Keep the path and swap the tool name:

```text
Glob(docs/**)  ->  Read(docs/**)
```

There is one exception to this advice: in an `--allowedTools` flag value, Claude Code accepts a `Glob` rule without warning. Elsewhere, such as a settings file, `--disallowedTools`, or `--settings`, make the replacement. A bare `Glob` rule with no path is a different case, since it's matched at the tool level and needs no change.